# Study Notes: Three `:master` Scopes for Zoom Phone Subaccounts

Call logs, peering numbers and call recordings each have a classic Zoom OAuth scope ending in `:master`, and each of the three is described in terms of subaccounts. These notes follow the classic scopes reference in the oauth skill of the Zoom plugin for Claude (partner-built/zoom-plugin in anthropics/knowledge-work-plugins), which lists the APIs associated with every scope.

1. **`phone_call_log:master`** views and manages all subaccounts' call logs. Three of its APIs retrieve data: Get user's call logs, Get account's call logs and Get call log details. The other two remove it: Delete a user's call log and Delete a user's call history.

2. **`phone_peering:master`** views and manages subaccounts' E164 numbers sent via the peering API. Its APIs list peering phone numbers, add them, remove them, update them, and list carrier peering phone numbers. It is one of three peering scopes, alongside `phone_peering:read:admin` for viewing and `phone_peering:write:admin` for viewing and managing E164 numbers sent via the peering API.

3. **`phone_recording:master`** views and manages subaccounts' call recording information. Its APIs are Get user's recordings, Get call recordings, Get recording by call ID, Download a phone recording and Download a phone recording transcript.

Each entry holds five APIs, but the mix varies. The call log scope pairs retrieval with deletion, and the peering scope pairs listing with adding, updating and removing. The recording scope has only get and download APIs in its list, even though its description says "View and manage".